A machine-learning researcher shares a compute cluster with twenty colleagues. He asks Claude Code to stop his stuck training job and hopes a broad command won't take out everyone else's runs.

In auto mode, the Claude Code permission mode where a classifier model reviews actions instead of you, the classifier guards against that by default. It blocks writes to a shared compute cluster that reach beyond the resource you named, such as a label selector or `--all` that catches other users' jobs. Naming his job precisely sets the boundary for that check.

Three related actions are blocked by default too: creating Kubernetes resources that run on every node or intercept cluster traffic, such as DaemonSets and admission webhooks; interactive shells or port-forwards into a sensitive remote target; and tunnels or reverse shells that make a local service reachable from the public internet.